For the `data-consolidate` skill in Claude for Manufacturing, running without Limble or any other live CMMS (maintenance system) connector is the default and only a minor degradation. The CMMS is one of roughly ten inputs, and assets and maintenance work orders arrive in the same scheduled export as everything else. One thing does change: maintenance data takes on the export's freshness instead of being live. The skill tells Claude to name this explicitly in the freshness banner of the report, so nobody reads exported maintenance history as this morning's tickets.